**Q: Our Claude Code self-hosted runners use Anthropic-managed git and sit behind a proxy that inspects TLS. We set `GIT_SSL_NO_VERIFY` long ago. Isn't that all we need?**

Not reliably anymore. The Claude Code 2.1.345 notes of December 10, 2026 listed a breaking change, in effect since 2.1.283, for Anthropic-managed git behind a TLS-inspecting proxy: `GIT_SSL_NO_VERIFY` may no longer be enough. Set `GIT_SSL_CAINFO` to the proxy's CA (certificate authority) file instead, substituting your own path:

```
GIT_SSL_CAINFO=/path/to/proxy-ca-file
```

If git began failing on those runners at 2.1.283 or later, check that variable first.